cosign 3 or later verifies a Claude Enterprise MCP tunnel release. `cosign verify` checks signatures and `cosign verify-attestation --type slsaprovenance1` checks provenance, for the Helm chart and both images. Fill the placeholders with digests from the MCP tunnel releases page.

```bash
(
  set -- \
    --certificate-identity-regexp '^https://github\.com/anthropics/(mcp-gateway|tunnel)/\.github/workflows/publish\.yml@refs/heads/main$' \
    --certificate-oidc-issuer https://token.actions.githubusercontent.com
  for REF in \
    us-docker.pkg.dev/anthropic-public-registry/charts/tunnel@<chart-digest> \
    us-docker.pkg.dev/anthropic-public-registry/images/tunnel-gateway@<gateway-digest> \
    us-docker.pkg.dev/anthropic-public-registry/images/tunnel-client@<client-digest>
  do
    cosign verify "$@" "$REF" > /dev/null &&
      cosign verify-attestation --type slsaprovenance1 "$@" "$REF" > /dev/null &&
      echo "Verified $REF" || exit 1
  done
)
```

The script prints one `Verified` line for each artifact that passes both checks.